**Q: We're looking at the live-streaming way of getting raw frames from Zoom on Windows. From what I understand, it hinges on the host's account as well as our own permission. True?**

True. Raw Streaming in the Zoom Windows Meeting SDK, which accesses raw data through live streaming permission, requires all three of these conditions at once:

1. The current user has raw live streaming permission.
2. The meeting host has a Pro, Business, Education or Enterprise account.
3. The meeting host is licensed for live streaming.

Two of the three concern the host, so the SDK user's own permission is not enough. The Zoom plugin in Anthropic's knowledge-work-plugins repository lists these requirements in its Windows raw video capture guide.